A QA tester can't reproduce a customer's bug in a Zoom App. She wants the app to report what that copy of Zoom can do, which version it is and where the app is running.

The Zoom plugin's troubleshooting guide, in Anthropic's knowledge-work-plugins repository, shows how to log this with the Zoom Apps SDK. Calling `getSupportedJsApis()` returns `supportedApis`, the APIs supported at runtime. The object returned by `config()` exposes `unsupportedApis`, `clientVersion` and `runningContext`.

```javascript
const { supportedApis } = await zoomSdk.getSupportedJsApis();
console.log('Supported APIs:', supportedApis);

const config = await zoomSdk.config({...});
console.log('Unsupported:', config.unsupportedApis);
console.log('Client version:', config.clientVersion);
console.log('Running context:', config.runningContext);
```

These values feed other fixes in the guide. A needed API listed in `unsupportedApis` means an old Zoom client, and a `NOT_SUPPORTED` error calls for checking the running context. The guide also says `config()` must be called before any other SDK method.